**Q: Any hard numbers on the silent-agent nudge, or is it just a nice idea?**

**A:** Anthropic tested it on coding tasks with Claude Opus 5.5. The technique is a turn-scoped system message (a beta Claude API instruction that lasts until the next user message), sent after the agent has gone several tool-calling steps without showing the user anything. With that reminder in place, the share of tasks containing a long silent stretch fell by roughly half. Cost showed no measurable change. Read the result with its limits attached: it was measured on Claude Opus 5.5 and on coding work, and it describes a reduction in long silences, not their disappearance.